A technical writer named Joana drafts long prompts for Claude Code, with one requirement per line. Because she hasn't found a comfortable way to break lines while typing, she composes each prompt in a text editor and pastes it in. She would rather choose her own key for starting a new line.

Claude Code has a keybinding action for this. A keybinding action is a named command that a key can be assigned to, and version 2.1.47 (February 18, 2026) added one called `chat:newline` for configurable multi-line input. Joana can bind the key she prefers to `chat:newline` and write multi-line prompts inside Claude Code itself. The action arrived in 2.1.47, so she first checks her installed version with `claude --version`.